All outbound traffic from a ski resort's data closet passes through a company gateway that relays web requests. A developer there is about to connect Claude to a lift-maintenance MCP server and has been guessing at firewall rules, opening one port at a time to see what works.

Guessing isn't needed. An MCP tunnel in Claude Enterprise has defined network requirements, and they cover three things: hostnames, ports, and forward proxy settings. The resort's gateway is a forward proxy, so the third item concerns it, while the first two inform the firewall rules. Claude Platform's "Network requirements" reference for these tunnels gives the details.

That gateway is separate from the tunnel stack's own proxy, which connects to MCP servers. The stack's proxy uses IPv4 only and logs `IP validation failed` for any address outside an allowed range.